**Questions and Answers About the Outreach-Composer Slop Test**

The Slop Test is a reference file in the outreach-composer skill of Anthropic's small-business plugin. Claude uses it to screen outreach drafts for wording that reads as machine-written.

**What are the four fast checks?**
They ask whether the business owner would say the sentence out loud, whether the message could be sent to a different company with two words changed, whether it opens by complimenting the prospect's business, and whether it includes a phrase the owner has never used.

**How does Claude judge whether a phrase is foreign to the owner?**
The fourth check directs Claude to compare the draft with the never-uses list in the shared voice profile. The file explains the stakes in one line: "One foreign phrase undoes an otherwise good message."

**Can a draft's shape give it away?**
Yes. The file lists five structural tells: a trio of neat parallel bullets, a sentence that repeats the previous one, paragraphs of identical length, em dashes everywhere, and a closing that summarizes the message. It reasons that real people write one thing or a messy list, do not pad, produce "lumpy" writing, and punctuate with commas and periods.

**How long may a message be?**
The ceiling depends on the type of message.

| Message | Ceiling |
|---|---|
| Cold, first touch | 120 words |
| Follow-up | 60 words |
| Warm or referral | 150 words |
| Post-meeting | 100 words |

Warm or referral messages get the most room and follow-ups the least, at half the allowance of a cold first touch.